Three pairs and a single make seven models that can keep thinking valid after the API condenses earlier messages into a summary. The single is Claude Haiku 5.5. The pairs are Claude Sonnet 5.5 with Claude Sonnet 5.6, Claude Opus 5.5 with Claude Opus 5.6, and Claude Fable 5.1 with Claude Fable 5.2. That lineup for the compaction and preserved thinking beta, offered through the Messages API, belongs to Claude Platform on AWS, which is a separate listing from Amazon Bedrock.